**We wrote our own agent loop long ago and don't want the SDK's tool runner. What do we have to handle ourselves when Claude uses both the browser and computer toolsets?**

Routing and skip tracking become your job. These rules apply to the beta toolsets in the Python and TypeScript SDKs.

For routing, read the call's `toolset_name`, which is `browser` or `computer`. Find the instance whose `toolset_name` (`toolsetName` in TypeScript) has that value, and answer the call with `tool_result` (`toolResult` in TypeScript) on that instance.

For failures, keep a separate record per toolset within each turn, since a failed call should skip only later calls to the same toolset. When you skip one, reply with the skipped-call text belonging to that toolset. The browser and the computer each have their own.